Near zero technical overhead for users is what Hostinger's team found it could deliver in its AI website builder, and it credited this to Claude's ability to understand complex, multi-step instructions. Comparing quality against other models, the team was "blown away by the detail and scope of what Claude makes possible from a single API call." Those words, quoted in Anthropic's case study, belong to Dainius Kavoliunas, Head of Product for Hostinger Horizons.